The admin console at a craft brewery group has a button labeled "Reset to normal" beside each employee's custom Claude allowance. Before shipping it, the developer wants to know what "normal" turns out to be.

The button calls `DELETE /v1/organizations/spend_limits/{spend_limit_id}` in the Spend Limits API, which is available to Claude Enterprise organizations only and needs an Enterprise Admin API key with `write:spend_limits`. The call removes a per-user override, the cap set for that one member. The member then falls back to whatever they inherit: their group, seat-tier or organization default.

There is a catch. When none of those levels has a default, the member becomes unlimited, so a reset can loosen spending instead of tightening it. Confirm that a default exists in claude.ai Organization settings, where defaults are configured, and after deleting check `GET /v1/organizations/spend_limits/effective`, where a `null` `amount` means unlimited.